A program manager with admin rights wants to pilot Claude's access to Jira tickets with one team before telling the rest of the company. Her plan is to save the setup now and limit it to that team's channel after lunch.

That order doesn't suit Claude Tag. The first credential added for a service, such as **Jira & Confluence**, from the **Claude's connectors** tab is on in every workspace and channel as soon as it is saved. Between clicking **Connect** and narrowing it, Claude could read and search Confluence pages and read, comment on, and update Jira issues from any channel. To give the connector narrower reach, she should look into where a new connector applies before saving it. The tab is under **Organization settings > Claude Tag > Claude's connectors**.